**Loud and quiet failures with Claude user profiles**

Mistakes with user profiles, the `uprof_` records that identify end customers on the Claude API, fall into two groups. Some return an error code, and others return none.

| What happened | What you observe | What to do |
| --- | --- | --- |
| The ID is malformed or unrecognized | The Claude API returns `400` | Send the stored `uprof_` ID |
| Profiles are created faster than the rate limit allows | `429` with a `retry-after` header | Slow down, and have the account team raise the limit before a bulk import |
| No ID is sent | The request is attributed to no end customer | Find the code path that omits it |
| `user_profile_id` is in the body on `/v1/chat/completions` | The field is ignored | Use the `anthropic-user-profile-id` header |
| The ID switches to or from a `passthrough` ID mid-conversation | Earlier thinking blocks can be lost | Keep one `passthrough` ID per conversation |

A `passthrough` profile is one for a company that buys API access from you. The `429` concerns only the rate of creation, because the number of profiles an organization holds is not capped. The header advice covers OpenAI SDK compatibility requests but not Amazon Bedrock, which expects the ID in the request body.

The loud `400` helps to expose the quiet cases. On each code path, send a request with `not-a-profile` as the ID and repeat it with a real one. Rejection followed by success shows that the API reads the ID there. Success on the first attempt shows that it does not.